**Q: Raw HTTP, no SDK. Which headers does the Claude Enterprise Plugins API want?**

Send `x-api-key` with your Enterprise Admin API key, and `anthropic-version: 2026-10-21`. Add `content-type: application/json` whenever the request has a JSON body. A plain listing call has no body, so two headers are enough:

```bash
curl https://api.anthropic.com/v1/organizations/plugins \
  -H "x-api-key: $ANTHROPIC_API_KEY" \
  -H "anthropic-version: 2026-10-21"
```

Here the key is read from the `ANTHROPIC_API_KEY` environment variable. Setting these headers yourself applies to requests made without the SDK or the `ant` CLI. Both of those tools send `anthropic-version` on your behalf.